**Salesforce stopped working after the admin's migration**

A Claude Desktop user whose Salesforce plugin quits working after the organization moved off the `headless-360` beta server is seeing expected behavior. Updating the marketplace and MCP server entries ends the old plugin's operation. The fix happens per user and has two parts: installing the replacement from **Plugins**, then connecting **salesforce** under **From your organization** with a browser sign-in to Salesforce. What broke is the beta's plugin, and what replaces it is the new Salesforce plugin from the `salesforce/salesforce-skills` marketplace.